Four conditions should hold before anyone drafts a DMCA counter-notice: a §512 notice caused the removal (a host's terms-of-service action does not qualify); there is a good-faith belief of mistake or misidentification; the user is ready to accept federal court jurisdiction in the original sender's district, designating a district if located outside the US; and the choice was made deliberately, with attorney input and not in reaction. This list is the "Confirm the predicate" step that opens counter mode in the takedown skill of the ip-legal plugin, from Anthropic's claude-for-legal repository.